Marisol runs a food truck and has just switched to an Android phone. Between lunch and dinner service she wants to ask Claude for help rewording her menu, and she would like something on her home screen that she can tap instead of typing a web address each time.

What she needs is Claude for Android, Anthropic's Claude app for Android devices. It is installed from the Play Store. Marisol opens the Play Store on her phone, searches for "Claude by Anthropic," and clicks "Install" on the app listing, which prompts the download. Her phone has to run Android 8.0 Oreo or above, because those are the versions that the app supports. If the app doesn't show up for her, an unsupported region, device or Android version may be the reason.